**`web_search_20250305` or `web_search`: which string goes in `exclude_tools`?**

Use `web_search`. The `exclude_tools` option of tool result clearing (`clear_tool_uses_20250919`, in the Claude API's context editing beta) refers to a tool by its `name`, and the versioned string is the tool's `type`. In this Python SDK request, which defines a text editor and web search, search is protected from clearing while the editor is not excluded:

```python
response = client.beta.messages.create(
    model="claude-opus-5-6",
    max_tokens=4096,
    messages=[{"role": "user", "content": "Write a Python unit converter script"}],
    tools=[
        {"type": "text_editor_20250728", "name": "str_replace_based_edit_tool"},
        {"type": "web_search_20250305", "name": "web_search"},
    ],
    betas=["context-management-2025-06-27"],
    context_management={
        "edits": [
            {"type": "clear_tool_uses_20250919", "exclude_tools": ["web_search"]}
        ]
    },
)
```

By the same rule, the editor would be listed as `str_replace_based_edit_tool`.